**Decision guide: launching the skill-creator eval viewer**

The skill-creator skill in Anthropic's claude-plugins-official GitHub repository shows test results to the user through `eval-viewer/generate_review.py`. The skill asks Claude to use this script and says there is no need to write custom HTML. How it is invoked depends on the environment and the iteration.

**Is a browser and display available?** If so, start the viewer in the background and keep its process ID:

```bash
nohup python <skill-creator-path>/eval-viewer/generate_review.py \
  <workspace>/iteration-N \
  --skill-name "my-skill" \
  --benchmark <workspace>/iteration-N/benchmark.json \
  > /dev/null 2>&1 &
VIEWER_PID=$!
```

**Is this Cowork or a headless environment?** Where `webbrowser.open()` is not available or there is no display, use `--static <output_path>`. The script then writes a standalone HTML file instead of starting a server.

**Is this iteration 2 or later?** Also pass `--previous-workspace <workspace>/iteration-<N-1>`.

**Where does the feedback end up?** In the viewer, the user moves between test cases with the prev/next buttons or the arrow keys, and clicking "Submit All Reviews" saves all of the feedback to `feedback.json`. The static mode adds a step. There the click downloads `feedback.json` as a file, and after the download it has to be copied into the workspace directory so that the next iteration can pick it up.